Daniel maintains a tool that recommends one supplier quote out of several, using Claude Opus 5 through the Python SDK. A colleague in purchasing asks why it chose the second-cheapest quote, and Daniel has only the final recommendation to show. His workaround has been a follow-up message asking the model to explain itself.

Extended thinking, the feature in which Claude reasons step by step before answering, can put its reasoning in the API response alongside the final text. On Claude Opus 5, thinking is adaptive and on by default, and adding `"display": "summarized"` to the `thinking` parameter returns the reasoning text:

```python
response = client.messages.create(
    model="claude-opus-5",
    max_tokens=16000,
    thinking={"type": "adaptive", "display": "summarized"},
    messages=[{"role": "user", "content": "Compare these three quotes: ..."}],
)
```

Here `client` is `anthropic.Anthropic()`. The response then carries thinking blocks as well as the text block with the recommendation.